**Flags accepted by `claude agents`**

`claude agents`, the Claude Code command that opens agent view for monitoring and dispatching parallel background sessions, takes two groups of setup flags. The first group sets defaults for the sessions you dispatch: `--permission-mode`, `--model`, `--effort` and `--agent`. The second group works as it does on the top-level `claude` command: `--settings`, `--add-dir`, `--plugin-dir` and `--mcp-config`. Opening agent view requires an interactive terminal.